**Pausing or removing in-session security review in Claude Code**

Someone who installed Claude Code's security-guidance plugin at user scope and wants a break from its automatic vulnerability reviews has two choices at the prompt. For a pause, the command is `/plugin disable security-guidance@claude-plugins-official`. For removal from that scope, it is `/plugin uninstall security-guidance@claude-plugins-official`. A refusal of both **Disable plugin** and **Uninstall** is what `/plugin` gives when managed settings enabled the plugin.